**Does `tool_choice` reach into the sandbox?**

*Someone with a mistaken assumption:* I believed that naming a code-only tool in `tool_choice` would make Claude write a script that calls it. True?

*Answer:* False. With programmatic tool calling on the Claude API, where Claude invokes tools from code execution (`code_execution_20260120` or later), `tool_choice` cannot force a programmatic call of a specific tool. There's also a hard rule on what it may name: the tool's `allowed_callers` has to include `"direct"`. A tool configured like this

```json
"allowed_callers": ["code_execution_20260120"]
```

has no `"direct"` entry, so naming it in `tool_choice` gets the whole request rejected with an HTTP 400 `invalid_request_error`.